The principal has asked Deshawn, a fourth-grade teacher, to run an AI session at the next staff development day. He has been drafting slides from scratch at night and isn't confident in his own skills yet.

Claude Academy has two courses for pK–12 educators, and they cover the two halves of his problem. "AI Fluency for pK–12 educators" (10 lessons, 1 quiz, 3 hours), created in partnership with Teach For America, builds a teacher's own practical AI fluency through the 4D Framework: Delegation, Description, Discernment and Diligence. "AI Fluency for pK-12 Train the Trainer" (4 lessons, 45 minutes) is for leading AI fluency training for colleagues, and it supplies a ready-to-run workshop kit grounded in the same framework. Deshawn can take the first for himself and use the kit from the second in place of his homemade slides.